Two of Chloe's background Claude Code tasks for her platformer game have stalled on questions. One offers a short list of options for a power-up, and the other asks openly what the title screen should say. She'd like to answer both without entering either conversation.

The peek panel in agent view handles both. She runs `claude agents` (agent view is in research preview), selects a row, and presses `Space`.

For a question with predefined choices, the panel lists them by number. With the reply input empty, she presses a choice's number to fill it in, then `Enter` to send it. She can also type her own answer instead.

For a question without predefined choices, she types the answer. When the empty input shows a suggested reply, `Tab` fills it in, and she can edit it before sending.